The two-configuration pattern is how Anthropic's Terraform provider manages Managed Agents resources inside a Claude API workspace that Terraform creates. Configuration one creates the workspace along with a federation rule for it, a rule that lets a workload exchange its identity token for access there. Configuration two then runs under a credential for the new workspace and holds the Managed Agents resources. A single `terraform apply` can't cover both jobs: the provider authenticates ahead of planning, and the credential fixes the workspace.